Two causes explain a Claude Compliance API 400 `invalid_request_error` about a file ID in the path: the ID went to an endpoint that does not take its form, or it was truncated or altered. The second case is fixed by recopying the ID from the response that supplied it. The message reveals which endpoint family objected. `/v1/compliance/apps/chats/files/*` answers `Invalid claude_file_id format: '...'`, and `/v1/compliance/apps/chats/generated-files/*` answers `Invalid claude_gen_file_id format: '...'`.